**Q: People's screenshots show MCP stuff in Claude for Desktop, but mine has none of it. I figured it would be visible by default. What am I missing?**

It isn't visible by default. The Model Context Protocol (MCP) UI elements only show up in Claude for Desktop if at least one server is properly configured. Servers are added under the `mcpServers` key of `claude_desktop_config.json`. This example registers a C# weather server on macOS or Linux:

```json
{
  "mcpServers": {
    "weather": {
      "command": "dotnet",
      "args": ["run", "--project", "/ABSOLUTE/PATH/TO/PROJECT", "--no-build"]
    }
  }
}
```

If you have already added an entry and still see nothing, check that the server is configured correctly and that you saved the file and restarted Claude for Desktop.